# How to look up a deployment with `anthropic_beta_deployment`

The `anthropic_beta_deployment` data source in the Anthropic Terraform provider (`anthropics/anthropic`, public beta) reads a Claude Managed Agents deployment, which is a configured instance of an agent. It accepts three arguments, all optional: `deployment_id`, `find_one_by` and `betas`.

**Step 1: use the ID if it is known.** The `deployment_id` argument is a String holding the deployment's unique identifier.

```hcl
data "anthropic_beta_deployment" "by_id" {
  deployment_id = var.deployment_id
}
```

**Step 2: otherwise, filter.** The `find_one_by` argument is a nested set of five optional filters:

- `agent_id` filters by agent ID.
- `created_at_gte` returns deployments created at or after a time, inclusive.
- `created_at_lte` returns deployments created at or before a time, inclusive.
- `include_archived` adds archived deployments when true.
- `status` takes `active` or `paused`, and omitting it allows both.

```hcl
data "anthropic_beta_deployment" "paused" {
  find_one_by = {
    agent_id = var.agent_id
    status   = "paused"
  }
}
```

**Step 3: handle archived deployments separately.** Archived deployments are excluded unless requested, since `include_archived` defaults to false. To include them, set it to true and remove `status`, because the two filters cannot be combined.

**Step 4: add beta header values only if needed.** The data source sends `managed-agents-2026-04-01` in the `anthropic-beta` header every time, along with the provider's `betas`. Its own `betas` argument, a List of String, supplies values on top of those.